An enablement lead at a consulting firm exports skill statistics and finds that some rows are labeled with cryptic ids. She needs to tell which skill each row describes.

Rows in `data` from the Claude API's Get Skill Usage endpoint (Claude Enterprise plan, `read:analytics` key) carry four identifying fields:

- `skill_name`: the skill's name, sometimes an opaque id.
- `skill_display_name`: a readable name for such ids. Organization-shared skills and skills from the organization's own plugins resolve. It is null for Anthropic-provided plugin skills and, generally, for a member's own skills.
- `plugin_id`: the plugin the skill came from, null when unknown and for Anthropic's plugins.
- `share_status`: `organization`, `private` or `public`, for claude.ai only. It is null for skills used only in Claude Code or Office, and when share-status reporting is not yet available.

For labels, she can show `skill_display_name` and fall back to `skill_name` when it is null.